**Q: I spend half my day flipping between my data and my slides. Is there a Claude product that works inside PowerPoint, or do I have to copy things over from a chat window?**

Claude for PowerPoint is the product for this. It is an add-in, so Claude works inside PowerPoint alongside your deck. The add-in can pull in data from outside sources and help you analyze that data directly in the presentation. Raw information becomes presentation-ready findings without switching between tools. Outside material comes in two ways: you can upload reference files, such as a data export or a research report, or you can use connectors, which are integrations with tools like Google Drive, Notion or Confluence.